The frontmatter of the generated skill template, a reference file of the data-context-extractor skill in Anthropic's data plugin (anthropics/knowledge-work-plugins), names the new skill `[company]-data-analyst`. Its description says the skill gives context for querying the company's warehouse type and lists three primary use cases:

```markdown
---
name: [company]-data-analyst
description: "[COMPANY] data analysis skill. Provides context for querying [WAREHOUSE_TYPE] including entity definitions, metric calculations, and common query patterns. Use when analyzing [COMPANY] data for: (1) [PRIMARY_USE_CASE_1], (2) [PRIMARY_USE_CASE_2], (3) [PRIMARY_USE_CASE_3], or any data questions requiring [COMPANY]-specific context."
---
```